**`"drop_block"` in brief**

`"drop_block"` tells the Claude API to remove thinking blocks that fail the prefix check and let the request succeed. A block fails that check when, for instance, `tools` changed after a model with preserved thinking produced it. The dropped blocks aren't billed, though dropping them can cost more. The value goes in `thinking.block_binding.prefix_mismatch_behavior`, needs the beta header `thinking-binding-controls-2026-08-01`, and covers only the request that carries it.

```json
{
  "thinking": {
    "type": "adaptive",
    "block_binding": {"prefix_mismatch_behavior": "drop_block"}
  }
}
```